**Configuration check and changed retention periods**

The configuration check is how a running Claude Desktop on third-party (3P) app finds a changed session retention period on a server, and it happens every 10 minutes by default. A change to an MDM profile is found once the profile reaches the device. In both cases the app then stops deleting idle sessions under the old period, without a restart. Until the app finds the change, it can still delete sessions under the old period.